# Troubleshooting: an HTTP header and the MCP message body disagree

**Applies to:** Model Context Protocol (MCP) revision 2026-07-28, Streamable HTTP transport.

**Symptom.** A gateway sits between an MCP client and server. It reads a value from a request's HTTP headers, while the JSON-RPC body of the same request holds a different value, and it is unclear which one counts.

**Background.** On Streamable HTTP, every message is sent as an HTTP POST to one MCP endpoint, and the answer comes back as a JSON object or as an SSE (server-sent events) stream scoped to that request. The transport copies selected fields of the body into HTTP headers. The purpose of the copies is to let intermediaries, such as the gateway, route and inspect requests with no need to parse the body.

**Which value wins.** The body does. All MCP protocol metadata travels inside the message body, where each request carries its protocol version and client capabilities in `_meta.io.modelcontextprotocol/*` fields. Headers are a mirror of selected fields, and the body stays the source of truth.

**What to check.**

1. Confirm that the request body includes its `_meta.io.modelcontextprotocol/*` fields. A header is an additional copy and does not replace them.
2. Compare the mirrored headers with the body fields they were copied from, and correct whatever made them differ.
3. Handle the mismatch under the Streamable HTTP binding's own rules. Any binding that mirrors metadata defines how mismatches are rejected.

**Other transports.** Mirroring body fields into envelope metadata (data carried around the message, such as headers) is optional: a binding **MAY** do it. A binding that doesn't mirror still carries the full metadata in the body.